**Which Python calls break on upgrade and which survive**

When moving structured outputs code to v1.0 or later of the Anthropic Python SDK, sort the calls by the kind of schema they pass. Those supplying a plain dictionary now fail with a `TypeError` and must switch to `output_config`. Those handing a Pydantic class to `stream()` or `parse()` keep running as written, without a beta header, since the SDK forwards the class as `output_config`. The argument to search for is `output_format`.

```text
output_format={...}    # schema dictionary: TypeError, use output_config
output_format=Model    # Pydantic model in parse() or stream(): works
```